**The `compact_20260112` edit on message threads**

`compact_20260112` is the edit for compaction at a token threshold, in which the API writes a summary once the conversation reaches that threshold. Message threads, the beta feature that keeps a Claude conversation on the server, accept one form of this edit. That support covers three platforms: the Claude API, Claude Platform on AWS, and Claude in Microsoft Foundry. Compaction on demand is a separate feature, and it is not available with threads.